**Receiving Claude's response piece by piece**

An application that wants to show output as it arrives can have the Claude Messages API deliver a response in increments. The pieces travel as server-sent events, abbreviated SSE, and every one pairs an event name with a JSON payload:

```sse
event: content_block_delta
data: {"type": "content_block_delta", "index": 0, "delta": {"type": "text_delta", "text": "Hello"}}
```

To get this behavior, set `"stream": true` in the request that creates the Message.